**Which permissions Claude Code asks for when you list none**

Marcus, a data analyst, connected a reporting tool to Claude Code without naming any permissions. Later he pointed its config at a specific login metadata address, and the permissions requested at sign-in changed. He wants to know why.

For a Model Context Protocol (MCP) server that uses OAuth, `oauth.scopes` pins the scopes, or named permissions, that Claude Code requests. With it unset, the MCP server determines the requested scope set. Claude Code doesn't request the full `scopes_supported` catalog from authorization server metadata that it discovered automatically.

A configured address is the exception. When `authServerMetadataUrl` is set, the metadata fetched from it still supplies its `scopes_supported` as the requested scopes. That accounts for what Marcus saw. To choose the list himself, he sets `oauth.scopes` to a space-separated string, which takes precedence over `authServerMetadataUrl`.